**The `peer-video-state-change` handler in React**

`peer-video-state-change` is the Zoom Video SDK event that the Zoom plugin's React example (anthropics/knowledge-work-plugins) listens to. Its handler reads `action` and `userId` from the payload. For `'Start'`, it attaches that user's video at `VideoQuality.Video_360P` and appends the returned element to a container ref; for any other action it detaches the video. The effect registers the handler with `client.on` once client and stream both exist, and its cleanup removes it with `client.off`.

```typescript
const handleVideoChange = async (payload: { action: string; userId: number }) => {
  const { action, userId } = payload;
  if (action === 'Start') {
    const element = await stream.attachVideo(userId, VideoQuality.Video_360P);
    videoContainerRef.current?.appendChild(element);
  } else {
    await stream.detachVideo(userId);
  }
};
```